Claude can revise a note it has already saved to Apple Notes when the details change. In Claude for Desktop on a Mac, with the "Read and Write Apple Notes" extension installed, a follow-up prompt is enough. One example is: "Sarah just texted that it's 25 people now. Update my Notes with 1.5x quantities for both the recipe and shopping list."